A parcel-delivery company's chatbot answers questions about shipments. To learn who is asking, the developer plans to have the bot send a link such as `https://app.example.com/login?token=abc123`, where the customer logs in with a Claude account and gets tied to the chat.

Sign in with Claude (beta) doesn't fit this plan, for two reasons. A sign-in must finish on the device that started it. If the callback, the redirect that carries the one-time code, can't reach that device, as with a chatbot, sign-ins must not start there.

The linked page is no workaround. Sign-ins must not start on a page that identifies a chatbot's or app's user from something a person can forward, and a token in the page's URL is such a thing. A code from the chatbot or app falls under the same rule.